Before sending a set of lesson prompts to Anthropic's k12-teacher-skills repository, a high school English teacher asks what others will be allowed to do with her text, and whether she can withdraw that permission later.

Section 2 of the project's Individual Contributor License Agreement (CLA), version 2.2, is the grant of copyright license. Subject to the agreement's terms and conditions, she grants the license to Anthropic and to recipients of software distributed by Anthropic. It is perpetual, worldwide, non-exclusive, no-charge, royalty-free, and irrevocable. It permits them to reproduce, prepare derivative works of, publicly display, publicly perform, sublicense, and distribute her Contributions and such derivative works. Since the license is irrevocable and perpetual, she cannot take it back and it has no end date. Since it is no-charge and royalty-free, it brings her no payment.